**What's the checklist for hosting an MCP server so the Claude app can use it? Can I deploy first and bolt on sign-in later?**

Sign-in comes first. The four steps, in order, are:

1. Add sign-in.
2. Accept requests over the network.
3. Deploy to a hosting service.
4. Enter the URL in the Claude app.

The order matters because a hosted MCP server with no sign-in lets anyone who has the URL call its tools. For a room booking server, that means anyone with the URL can book rooms. The one exception is a server whose tools are all safe for anyone to use; otherwise, have sign-in in place before you host.